**We're about to build our first agent, and my manager wants to design the full, sophisticated system on day one so we never have to rework it. I'd heard Anthropic suggests starting small. Am I right?**

You are. Under the principle "start simple, scale intelligently," Anthropic's guide "Building effective AI agents" suggests that teams begin with single-purpose agents that do one thing well, then gradually develop them into more sophisticated systems as requirements evolve. The guide gives three reasons you can take to your manager. Simple systems cost less to run because they use fewer tokens and less compute. They are easier to debug when things go wrong. They also give you clear metrics that tie to business outcomes.